**QR code payment and real-time delivery tracking in a Claude conversation**

Placing a food order, paying for it and following its delivery can all be handled in a single conversation with Claude, according to one entry in the Claude marketplace. In that entry's words, users can "Place orders, track deliveries in real time, and pay securely with QR codes, all in one conversation." The integration being described is the Zomato MCP server, which brings the online food ordering service Zomato into Claude.